**Q: My draft from Anthropic's clinical-trial-protocol skill has no p-value column in the baseline characteristics table. I assumed the arms had to be tested against each other to show they match. Did something get dropped?**

Nothing was dropped. The Step 4 reference of the skill (anthropics/healthcare repository) specifies that baseline comparisons between treatment arms are descriptive only. Table 1 in protocol Section 9.4.5 reports summary figures for the Intervention Arm, the Control Arm and the Total, with no statistical testing between arms and no p-values. The skill's stated rationale is: "Randomization ensures balance; hypothesis testing at baseline is inappropriate". The table is still meant to demonstrate that the groups are comparable at baseline, and it does so through descriptive statistics alone.